Haloo Trademark Clearance provides two tools in Claude: `get_clearance_report` and `search_trademark`. Those are the only names under the Tools heading of its Claude marketplace listing. The listing as a whole connects Claude to Haloo for trademark clearance workflows, in which each search covers one mark in one jurisdiction.